**My hands get tired from typing all day. Is it true that I can just talk to Claude out loud in Claude Code?**

Yes. You can have a voice conversation with Claude in Claude Code on web and desktop. The feature is in beta, and it is offered on four plans: Pro, Max, Ultra, and Team. A developer on a Max plan, for example, can open Claude Code on the web or on desktop and talk with Claude by voice. Keep both conditions in mind, the surface (web or desktop) and the plan, when checking whether you have it.